# Questions about using Python with Claude on Amazon Bedrock

**How do I send a message with Anthropic's Python SDK?**

Use the `AnthropicBedrock` client. This example calls Claude Opus 4.6 on the `bedrock-runtime` endpoint with explicit temporary credentials:

```python
from anthropic import AnthropicBedrock

client = AnthropicBedrock(
    aws_access_key="<access key>",
    aws_secret_key="<secret key>",
    aws_session_token="<session_token>",
    aws_region="us-west-2",
)

message = client.messages.create(
    model="global.anthropic.claude-opus-4-6-v1",
    max_tokens=256,
    messages=[{"role": "user", "content": "Hello, world"}],
)
print(message.content)
```

Claude Opus 4.6 doesn't support API version `2026-10-21` on Bedrock, so install the earlier major version with `pip install -U "anthropic[bedrock]<2"`.

**Why does my client raise `ValueError`?**

One cause is a region that cannot be resolved. If `aws_region` is left out, the client tries `AWS_REGION` / `AWS_DEFAULT_REGION` first. Next comes the region set for the boto3 session or AWS profile, `~/.aws/config` included. The error appears when all of these come up empty.

**Can Python tell me which Claude models Bedrock offers?**

Boto3 can:

```python
import boto3

bedrock = boto3.client(service_name="bedrock")
response = bedrock.list_foundation_models(byProvider="anthropic")

for summary in response["modelSummaries"]:
    print(summary["modelId"])
```

**Should I paste those IDs into `model`?**

Usually not. They are base model IDs, and in most regions an unprefixed base ID fails with HTTP 400. An inference profile ID adds a routing prefix such as `global.`. Running `aws bedrock list-inference-profiles --region us-west-2`, with your region in place of `us-west-2`, shows the profile IDs callable from there.